**We have several federated connections in Claude Tag. When a request fails in Slack, how can I tell which one broke?**

Read the reason in the thread. A request that can't be sent with a federated credential fails with an HTTP status and a one-line reason, and Claude usually quotes it. Reasons that come with HTTP 403 or 502 can name the connection in parentheses, like this:

```
("gateway.example.com")
```

The name isn't always there. It is left out in cases such as a channel where Claude has channel-only access, and the two reasons that come with HTTP 503 don't name the connection at all. In those cases the reason line won't identify the connection for you.